A computer science teacher named Oren is preparing a lab for his students. He wants them to follow the Claude Academy lesson on defining tools with MCP (the Model Context Protocol), but in a fresh folder of their own instead of the course's prepared project. He needs to know what to list as the dependency so every student's code runs.

The lesson is written for version 1 of the MCP Python SDK. The course project's setup installs that version automatically, but anyone building their own project should install `"mcp[cli]<2"`, which keeps the SDK below version 2. The pin matters because the lesson creates its server with the `FastMCP` class:

```python
from mcp.server.fastmcp import FastMCP
```

Version 2 renamed that class to `MCPServer`, so this import fails there. Oren adds `"mcp[cli]<2"` to his lab handout as the requirement students must install.